**Tools a user adds to their own claude.ai account**

Gmail, Google Drive, and a custom MCP server are examples of tools that a person can add to their own claude.ai account, where they appear at `claude.ai/customize/connectors` (**Customize > Connectors**). They are distinct from the connectors that an admin adds for Claude Tag in Slack. In Claude Tag's vocabulary, a tool added by the user this way is a personal connector.